One designer is joining an agency's client team and another is moving to a different account, so the studio manager's onboarding script must update who belongs to the team's group in Claude Enterprise. The Claude API's beta endpoints handle RBAC Group membership with three calls:

```
GET    /v1/organizations/rbac_groups/{rbac_group_id}/members
POST   /v1/organizations/rbac_groups/{rbac_group_id}/members
DELETE /v1/organizations/rbac_groups/{rbac_group_id}/members/{user_id}
```

The `GET` lists current members, the `POST` adds a User, and the `DELETE` removes the User identified by `{user_id}`. The script can list members, add the newcomer and remove the departing designer. There is one limit: membership of groups provisioned by an identity provider, which have source type `"scim"`, cannot be modified via the API, so adding and removing are unavailable for those groups.